`code_execution_20250825`, `code_execution_20260120` and `code_execution_20260521` are the current versions of the Claude API code execution tool, and each builds on the one before it. All three are accepted by every model that supports the tool. An `anthropic-beta` header is not needed for any of them, although the legacy code execution beta headers still work as valid opt-ins. The version string goes in the tool's `type` field, shown here for the Python SDK:

```python
tools=[{"type": "code_execution_20260521", "name": "code_execution"}]
```